Prompt cache isolation on the Claude API follows workspace boundaries. A workspace is the unit that separates projects, environments or teams inside a Claude Platform organization, and each one's prompt caches are kept apart from the others'. On cloud platforms the rule is narrower: only some of them isolate prompt caches by workspace. Confirm the behavior for your cloud platform before you assume it matches the Claude API.